**Do I have to wait out the hour for idle sessions to let go of their workers? My tool call is stuck behind them on self-hosted Claude Managed Agents (Compose).**

No, archive them instead. If `docker ps --filter label=cma-server.sandbox` lists 10 containers, all 10 workers are taken. Get the session IDs in your `docker compose` terminal:

```bash
docker ps --filter label=cma-server.sandbox --format '{{.Label "cma-server.session"}}'
```

In your `ant` CLI terminal, press Ctrl+C to leave the chat, archive each listed session you don't use, and reconnect (`SESSION_ID` holds your waiting session's ID):

```bash
ant beta:sessions archive --session-id <session-id>
ant beta:sessions connect "$SESSION_ID"
```

Your tool call completes once a worker takes its session.